When a text with a code arrives during Claude sign-up but the code is not accepted, keep in mind that these phone verification codes do not stay valid indefinitely. The latest code is the one to use. To get a fresh one, restart verification and type the new code in immediately upon receiving it; the option that does this is "Try again."